Model-generated expression data that can be treated like the results of a laboratory experiment on human samples is what one Claude marketplace listing says it delivers. The claim belongs to the listing for Synthesize Bio, and it concerns the profiles generated by the platform's Gene Expression Model, known as GEM, after a user describes an experiment in natural language.